A Slack workspace that has done no setup can still use oncall skills with @Claude Tag: they work from what the channel shows and offer setup once. Results are better when team context exists, such as naming patterns for channels, the rotation and its services, reachable tools, runbooks, dashboards and incident practices. That context lives in a single workspace file with a section for each team, called the oncall memory, which each skill of the claude-tag-oncall plugin checks first and which `oncall-init` saves.